Picture a Java cleanup job that finds an old Claude Managed Agents (beta) environment with sessions still tied to it. Deletion is unavailable in that state: `client.beta().environments().delete(environment.id())` succeeds only when no session references the environment. The job can still retire it without interrupting those sessions by making it read-only, and the Anthropic Java SDK method for that is `archive`.

```java
client.beta().environments().archive(environment.id());
```